**Q: How does the saas-msa-review skill decide how big a markup should be, and is replacing a full clause ever allowed?**

The skill, in Anthropic's claude-for-legal repository, tells Claude to default to the smallest edit that achieves the playbook position. A word is replaced before a phrase ("twelve (12)" → "twenty-four (24)"), and a phrase before a sentence ("paid by the Buyer" → "paid and payable by the Buyer"). A subclause is restructured before the sentence is replaced, and a sentence is replaced before the clause. A whole clause is replaced only when the counterparty's version is so far from the team's position that surgical edits would be harder to read than a fresh draft, and the transmittal should then say so.